**Retiring prototype agents, and shielding the real one**

A dozen prototype quoting agents clutter the workspace of a moving company. The developer wants to get rid of them, and also wants contractors' roles unable to alter the agents that remain.

Agents on Claude Platform on AWS support archiving only; hard deletion is not offered. Cleanup goes through `POST /v1/agents/{id}/archive`, authorized by the IAM action `ArchiveAgent`.

That name explains a common gap. A deny on `aws-external-anthropic:Delete*` does not block `ArchiveAgent`, so such a rule cannot keep a contractor from archiving the live quoting agent. Closing every write route under `/v1/agents` takes three denies:

```text
aws-external-anthropic:CreateAgent    POST /v1/agents
aws-external-anthropic:UpdateAgent    POST /v1/agents/{id}
aws-external-anthropic:ArchiveAgent   POST /v1/agents/{id}/archive
```

The cleanup role is allowed `ArchiveAgent`, and the contractor roles carry all three denies.